A new analyst at an insurer has finished downloading all the public rule tables and wonders whether she can start screening now, before anyone has exported the company's own billing and membership records.

She cannot, because the fraud-detection skill in Anthropic's `anthropics/healthcare` repository treats those records as payer-supplied data that is not public. Six tables fall in this group:

```
claims
claim_lines
claim_dx
members
enrollment
inpatient_stays
```

They come from the customer's claims system or 834 feeds and are mapped into `corpus.duckdb` by following `LOAD-CLAIMS.md`. The public tables she downloaded live separately, in `reference.duckdb`, and the skill's detectors join claims against them. REFERENCE-DATA.md states the limit directly: "The reference layer never substitutes for these." Her next task is to get the company's data and load it as `LOAD-CLAIMS.md` describes.